**Writing the shutdown routine for a Java service that calls Claude asynchronously with its own `completionExecutor`. What order, and what do I need to watch?**

First wait for outstanding async calls to finish, then close the Anthropic Java SDK client. Closing too early can make a call fail with `RejectedExecutionException`.

```java
CompletableFuture<Message> pending = client.messages().create(params);
pending.join(); // let the call finish before closing the client
```

Here `client` is an `AnthropicClientAsync`. The second point concerns the executor you supplied to start requests and process responses. When it is an `ExecutorService`, closing the client shuts it down as well. Anything else that relies on it, whether another client or unrelated application code, loses it at that moment, so the executor should belong to this client alone.